**Annotated listing: a TypeScript container that serves one session and exits**

In the sandbox-per-session pattern for Claude Managed Agents (beta) self-hosted environments, a poller on the host claims a work item and starts a container for it. The TypeScript entrypoint below runs in that container, and `client` is the Anthropic SDK client.

```typescript
const controller = new AbortController();
process.once("SIGTERM", () => controller.abort()); // (1)
process.once("SIGINT", () => controller.abort());

await new EnvironmentWorker({
  client,
  workdir: "/workspace",
  signal: controller.signal,       // (2)
  memorySyncIntervalMs: 10_000,    // (3)
  memorySyncDeletions: "log_only",
}).handleItem();                   // (4)
```

**(1) and (2)** `EnvironmentWorker` installs no signal handlers, so the entrypoint links SIGTERM and SIGINT to an abort and passes the worker the signal. Python reaches the same result by cancelling the task that runs `handle_item()` through `loop.add_signal_handler(signum, task.cancel)`, and Go derives its context from `signal.NotifyContext(ctx, os.Interrupt, syscall.SIGTERM)`. A cancelled worker still uploads changed memory files, while a killed one runs no teardown.

**(3)** These two lines are optional. TypeScript accepts memory settings in the constructor's options object. Go takes them in `environments.EnvironmentWorkerOptions`, and Python takes them in either the `EnvironmentWorker` constructor or the `client.beta.environments.work.worker()` factory.

**(4)** `handleItem()` services a single work item that is already claimed, without polling. The Go equivalent is `environments.NewEnvironmentWorker(client, environments.EnvironmentWorkerOptions{Workdir: "/workspace"}).HandleItem(ctx, environments.HandleItemOptions{})`.

The listing assumes that the image has a writable `/mnt/memory`, where the worker places attached memory stores. A bind mount to the host is unnecessary: changes are uploaded before the sandbox exits, and discarding the container leaves nothing behind to remove. When stopping a container early, send a signal that line (1) handles so that this upload happens.